**Q: Longtime CAD user here. In Claude 3D Builds, how do I check a distance, look at the internals, and roll back a bad change?**

Claude 3D Builds, in beta on Pro, Max, and Ultra plans, has a control in the artifact for each. Click "Measure" to check a distance. To see inside the design, use either "Section" or "Explode." Rolling back goes through the version number shown at the top of the artifact, such as v3: click it, choose the version you want, and then click "Restore this version." For example, if v3 went wrong and v2 was fine, pick v2 from that list and restore it.